**What becomes of a held tool call after you leave the loop**

Breaking out of an Anthropic Python SDK tool runner loop while a call is held does not settle its fate; the next step does. Starting a new runner on the same message thread is the one path that answers the call with an error result. Handing the beta `resumption` token to a runner executes it, and so does calling `until_done()`. For a reply that ended at `max_tokens` or `server_timeout`, execution falls to the thread's next runner, since `until_done()` then only releases the hold.